**Finance gave me Usage and Cost Analytics API access for our Claude organization. Is there any reason left to open the repo?**

Yes. The Usage and Cost Analytics API reports give you measured token and dollar figures, but some structural facts appear in no usage report. The code that builds your Claude API requests shows whether a manual is pasted into every call, whether tool results pile up across agent turns, and whether files enter the context at full size. Read it alongside the reports.

The same code reading is the fallback when the reports are out of reach: you have no credential for them (individual accounts have none), or your traffic runs on a cloud platform that they do not cover. In that case you estimate the token profile from the request-building code, and you label the result as an estimate.